Where does a Rust program say which beta Claude API feature it wants? In the beta Anthropic Rust SDK, the answer is the request parameters, in the same builder chain as the model, `max_tokens` and messages:

```rust
let question = BetaMessageParam::user("Hello, Claude");
let params = MessageCreateParams::builder()
    .model(Model::ClaudeOpus5_6)
    .max_tokens(1024)
    .messages([question])
    .add_beta(AnthropicBeta::ContextManagement2025_06_27)
    .build();
let message = client.beta().messages().create(params).await?;
```

The types come from `anthropic::types::beta`, and the builder method that names the beta before `build()` is `add_beta()`.